**Two image sizes in one zoom call**

A zoom tool for Claude deals with two versions of an image. Claude picks coordinates on the resized copy it was shown, while the crop should come from the full-resolution original so that every available pixel is used. The handler consequently needs the original plus the dimensions of the viewed copy, which `prepare_image()` creates before upload. In the Claude Cookbook's Python recipe, the function that accepts both, along with the four pixel edges, and answers with text and image blocks for the tool result is `handle_zoom()`.

```python
view = prepare_image(chart_image)
result = handle_zoom(chart_image, view.size, x1=0, y1=0, x2=view.width, y2=int(view.height * 0.3))
```